Values like "UTC" and "America/Los_Angeles" are IANA timezone identifiers, and that is the format in which the cron schedule of a Claude Managed Agents deployment states its timezone. A deployment is a configured instance of an agent with an optional schedule. When the Anthropic Terraform provider reads one through the `anthropic_beta_deployment` data source, the identifier appears in the read-only attribute `schedule.cron.timezone`.